Sixty graded crossword-hint conversations sit in a puzzle app's repository as its eval, a scored test set. The developer suspects that history edits are discarding Claude's earlier reasoning and would like to know what that does to quality and token counts.

On the Claude Messages API, preserved thinking keeps a `thinking` block valid only while the `system` prompt, `tools` and messages ahead of it stay the same. The `claude-api` skill in Claude Code finds and fixes edits to that history:

```text
/claude-api preserved-thinking-migration
```

Because this project has an eval, the skill adds a comparison to its five steps: scores and token usage with and without dropped `thinking` blocks. That comparison depends on the project having an eval.

The subcommand's test requests and replays are billed at the model's normal rates, and the skill states the cost and asks for approval beforehand.